The CAIS onboarding rules in Anthropic's Claude for Financial Advisors plugin include a disclosure step. After sending the example education question, Claude is told to say that it asked CAISey, CAIS's assistant, and that the question is now one of the advisor's own threads in their CAISey history. The stated purpose is that a thread the advisor doesn't remember opening will be no surprise when they see it there.